`e.body` on a caught `anthropic.APIStatusError` gives Python code the error body of a failed message thread request (beta, Claude Messages API). The code identifying the failure, such as `thread_not_found`, sits at `error.details.error_code`. The helper below swaps in `{}` when the body isn't a dict or when `error` or `details` is missing. An error carrying no code yields `None`, matches no thread case, and gets re-raised.

```python
def error_code(e: anthropic.APIStatusError) -> object:
    body = e.body if isinstance(e.body, dict) else {}
    return ((body.get("error") or {}).get("details") or {}).get("error_code")
```